The `org:admin` scope is one of two conditions for managing organization resources with a Workload Identity Federation profile in the Anthropic Terraform provider on the Claude API. The profile's federation rule has to grant that scope. The same rule also has to target a service account whose `organization_role` is `admin`, because the default role, `developer`, is insufficient. A rule with `org:admin` is created in the Claude Console.